**Linked files: level three of a Claude skill**

Linked files make up the third level of progressive disclosure, the three-level system that Claude skills use to load content. Anthropic's "Complete Guide to Building Skills for Claude" describes them as additional files bundled within the skill directory. Claude can choose to navigate and discover them only as needed. They come after the first level, the YAML frontmatter, and the second, the `SKILL.md` body.